A freelance developer building a notes tool has the address of a document as an ordinary Python string. She wants her Model Context Protocol (MCP) client to ask the server for that document and is unsure how to hand the address over.

The document is an MCP resource, meaning information that the server exposes for inclusion in prompts, and its address is a URI. In a Python MCP client she wraps the URI string in pydantic's `AnyUrl` type and passes it to the session's `read_resource` method:

```python
from pydantic import AnyUrl

result = await self.session().read_resource(AnyUrl(uri))
```

The call is awaited, so it belongs inside an `async` method of her client. The `result` that comes back has a `contents` list holding the resource.